**`listSubkeys` during resume**

`listSubkeys`, named `list_subkeys` in Python, is an optional method of the Claude Agent SDK's `SessionStore` interface for mirroring transcripts to your own backend. When a session is resumed from the store, the SDK calls it to restore subagent files, the transcripts mirrored under `subagents/agent-<id>` subpaths. If the adapter leaves the method out, resume materializes only the main transcript. Its TypeScript signature:

```typescript
listSubkeys?(key: {
  projectKey: string;
  sessionId: string;
}): Promise<string[]>;
```